# Self-test: thinking and tool calls on the Claude API

The questions use Anthropic's inventory example, a Python agent that calls `claude-opus-5-6` with adaptive thinking and a `get_record` tool. Its records are made up, and its printed thinking and answers are illustrations.

**1. The first question needed supplier SUP-2's record. The follow-up asks whether MUG-9 can share an order. Which records does the second turn fetch?**
Only MUG-9. The SUP-2 result, with its 200-unit minimum order, is still in `messages`, so Claude reads it from there.

**2. That second turn begins with a `tool_use` block and no thinking. Is this an error?**
No. Adaptive thinking doesn't put a thinking block in every response, and here the thinking comes after the result. A loop that appends `response.content` whole and branches on block type handles it unchanged.

**3. One response holds two `tool_use` blocks. How many messages carry the results?**
One. Build a `tool_result` block for each call, set `tool_use_id` to that call's `id`, and append `{"role": "user", "content": results}`.

**4. What does the example send for an ID that has no record?**
A normal `tool_result` whose content is `"Not found"`.

**5. In one run on Claude Opus 5.5, a turn logged 733 output tokens and 148 thinking tokens. Was the output 881 tokens?**
No, it was 733. The 148 are part of that total. The turn before it logged 595 output tokens, including 99 for thinking. Thinking also returns as input on later requests.

**6. The loop exits whenever `stop_reason != "tool_use"`. What is missing before production?**
Two things are missing. It needs handling for the other stop reasons, such as `max_tokens`, and a limit on the number of requests in one turn.